A fitness-coaching app retries every failed call five times with growing delays. One conversation fails all five attempts with a 400 saying that a `thinking` block is bound to a different conversation.

This is the preserved-thinking check of the Claude API. Models such as Claude Sonnet 5.5 bind each thinking block to the system prompt, tools and messages before it. In `error` mode, meaning `thinking.block_binding.prefix_mismatch_behavior` is `"error"` under the beta header `thinking-binding-controls-2026-08-01`, a mismatch rejects the request before any output is produced.

Waiting does not help, because resending the same body fails the same way. The request has to change. The error text names two options: remove the block, or set `prefix_mismatch_behavior` to `"drop_block"`, which loses the reasoning after the edit. Diffing consecutive requests shows what the app altered.